# Open questions in a freedom-to-operate triage

A freedom-to-operate (FTO) triage is a structured first look at patents that could block a product. The `fto-triage` skill in the ip-legal plugin of Anthropic's claude-for-legal repository tells Claude that each patent surfaced should produce a list of open questions. These are matters that a real FTO study would answer, and the triage states them plainly instead of settling them.

The skill offers five examples. Enforceability comes first: whether the assignee has been named, and whether there are standing issues, inventorship defects or recorded assignments. A second question asks what the applicant said about a term during prosecution, the process of obtaining the patent, and whether that limits the claim. A third asks whether the claim went through an inter partes review (IPR) or reexamination, and what the Patent Trial and Appeal Board (PTAB) said about scope or validity. The fourth concerns a license that may already be available, through a standards pool, patent marking or an open patent non-assertion commitment. The last is the assignee's real-world enforcement history.

The same restraint applies when a patent appears expired, abandoned or unenforceable. Confirming in-force status is an attorney's job under the skill, not the triage's.

Facts that the memo does record still need checking. Before anyone relies on them, every patent number, claim quote, date and prosecution fact must be verified against USPTO PatentCenter / PAIR, the EPO register or a national equivalent. The memo template singles out claim quotes as the most common place for errors, since one word changes the analysis, and it says not to cite a result that cannot be opened.